Users of Hana's editor plugin complain that a newly added tool takes minutes to show up. Her logs reveal that the Model Context Protocol (MCP) server announced the change at once, but her client skipped the message because its stored tool list had not yet expired.

The message should win. MCP proposal SEP-2549 (created 2026-04-09, Final) gives results a time-to-live, `ttlMs`, in milliseconds, and states that a relevant notification received while that time-to-live is active invalidates the cached response. The client SHOULD then re-fetch regardless of how much time remains. For a `tools/list` result the relevant notification is `notifications/tools/list_changed`. Hana updates her handler so that this notification drops the cached tools immediately and triggers a new `tools/list` call, whose response brings its own `ttlMs`. SEP-2549 does not reflect later protocol changes, so she also reads the current MCP specification.